**Letting other people install a Zoom Team Chat app**

Teammates can install a Zoom app under test once its developer opens Local Test, chooses Generate Authorization URL and shares the result with them. Production users need a different route, in which the app is submitted for Zoom review and then published. An app that is neither in Local Test nor published leaves people unable to add it, which the Zoom plugin's Team Chat troubleshooting guide in anthropics/knowledge-work-plugins lists as "Users can't install the app".